Trials that draw on a person's medical chart or on diagnostic results from regular care, whether for screening or for collecting trial data, should follow Health Insurance Portability and Accountability Act (HIPAA) rules, other relevant federal or state laws and local institutional requirements, as applicable. The protocol should then identify the information that will come from reviewing existing data. That condition is stated under Efficacy Assessments, Section 8.1 of `FDA-Clinical-Protocol-Template.md`, in the clinical-trial-protocol skill of the anthropics/healthcare GitHub repository.